**Recipe: one Python fetcher for both Access Transparency event types**

Access Transparency, once enabled for an eligible organization, writes `anthropic_access` events for human views by Anthropic personnel and `cmek_preserve` events for content Anthropic preserves. Both arrive on the Compliance API Activity Feed, and their fields are identical except for the type. A fetcher therefore needs only the filter value as an argument, and one parser handles either result.

```python
import os
from datetime import timedelta
import requests

def back_business_days(moment, days):
    while days:
        moment -= timedelta(days=1)
        if moment.weekday() < 5:  # skips weekends only
            days -= 1
    return moment

def fetch(activity_type, previous_end, now):
    response = requests.get(
        "https://api.anthropic.com/v1/compliance/activities",
        params={
            "activity_types[]": activity_type,
            "created_at.gte": back_business_days(previous_end, 2).isoformat(),
            "created_at.lt": now.isoformat(),
            "limit": 50,
        },
        headers={
            "x-api-key": os.environ["ANTHROPIC_COMPLIANCE_ACCESS_KEY"],
            "anthropic-version": "2026-10-21",
        },
    )
    response.raise_for_status()
    return response.json()
```

Call `fetch` once with `"anthropic_access"` and once with `"cmek_preserve"`, passing timezone-aware datetimes. It retrieves a single page, so check `has_more` in the response.

**Why the window reaches backward.** The Activity Feed's usual indexing lag is 1 minute, and these two types do not follow it. They usually show up shortly after `created_at`, but one can become visible as much as 2 business days later. A window that began exactly at `previous_end` would never revisit the period such an event belongs to. Two business days is the minimum overlap, and the helper ignores holidays, so widen it as needed. Overlapping windows return some events twice, so deduplicate on `id`.

**What not to build on this.** Delivery is within 2 business days of the access or preservation, which rules the feed out as a real-time alerting channel. Polling more often does not shorten that delivery period.